**Minute-level view of an overnight job**

*A batch job ran for about ten hours last night. Can the Usage and Cost Analytics API chart it minute by minute, per project?*

Not in one request. For reports grouped by project or project tag (beta, header `analytics-usage-cost-2026-08-24`), `time_bucket_width=1m` covers 6 hours at most, so ten hours takes two requests. Switching to `1h` raises the ceiling to 3 days and covers the whole night at once.

Both bucket widths come with the same conditions. `group_by[]` can't contain another dimension such as `model` (`cost_type` and `token_type` don't count as one), it can hold no more than 1 project tag, and `ending_at` is required because you set `time_bucket_width`. Breaking any of these limits returns a `400` error.